Someone holding the egress gateway's certificate authority key could pose as any website to the sandboxes of a self-hosted Claude Managed Agents deployment on Kubernetes. The `openssl req` command that creates the authority, with `-days 825` for a certificate lifetime of 825 days, leaves that key on disk. After loading it into the `cma-egress-ca` Secret, remove the local file, `egress-ca.key`.